# Handover note: certificate duties after an MCP tunnel goes live

This note is for whoever takes over a Claude Enterprise MCP tunnel whose tunnel stack runs on Kubernetes from the Helm chart. The chart's deployment steps yield a reference deployment, so fitting it to the organization's security requirements falls to the team that runs it. Certificates are one recurring duty, and the duty depends on how the stack's proxy (`mcp-proxy`) got its server certificate. The `certificates` block in `values.yaml` shows which option is in use.

**If the block has `serverCertSecret`**, the install uses "Your own server certificate":

```yaml
certificates:
  serverCertSecret: tunnel-tls
```

The proxy was given its certificate through the `tunnel-tls` Secret. During setup, that Secret was created from the directory with the certificate and its key, here for an install named `mcp-tunnel`:

```bash
kubectl -n mcp-tunnel create secret generic tunnel-tls \
  --from-file=tls.crt --from-file=tls.key
```

Such a deployment has no setup component and no renewal job. Nothing in it renews the server certificate, so you renew it yourself before it expires.

**If the block has `caSecret: tunnel-ca`**, the install uses "Your own CA", where the team created a certificate authority (CA) for the tunnel and gave it to the setup component. That CA is valid for 5 years. The date to record is earlier than the expiry date, because the replacement has to happen more than 90 days before the CA expires.